Aiko, a nurse recovering from knee pain, is about to type "give me knee exercises" into the Claude desktop app on her Mac, where the "Read and Write Apple Notes" desktop extension is connected so that Claude can save to Apple Notes.

A fuller prompt serves her better. It should state what she is working on, any limitations or goals, and the format that would help her follow through. It can also name the note to create:

```
I've been dealing with knee pain, and my doctor recommended I strengthen the muscles around it. I'd like a routine I can do on my own.

Save this to my Notes app as "Knee Strengthening Routine" so I can pull it up on my phone while I'm exercising. Keep it scannable, with clear headers.
```

Aiko should show the routine to her doctor or physical therapist before starting it.